**Each time the MCP tunnel's server certificate renews, do we end up with a new CA as well?**

The CA stays the same. That holds in both modes of Anthropic's Helm chart for MCP tunnels (research preview on Claude Platform).

With programmatic access, the `-cert-renew` CronJob signs the fresh certificate locally, using the CA already stored in the Secret. It makes no API calls and needs only the Kubernetes RBAC that the chart grants.

Without programmatic access, you sign the new certificate yourself with the `data/ca.crt` and `data/ca.key` files kept from the install. Do not regenerate that CA.

Whichever mode produced it, the proxy hot-reloads the new certificate from the Secret mount.